A documentation manager knows exactly what an acceptable release note contains, yet her developer spends hours reading an agent's drafts and sending them back by hand. They want the checking and revising to happen before a person looks.

Outcomes, a Claude Managed Agents feature that Anthropic introduced at Code w/ Claude SF 2026, handles that loop. The developer defines a rubric, meaning a description of what a good output looks like. A separate grader then evaluates each result in its own context window, apart from the agent that produced the work. When a result falls short, the grader sends the agent back to revise until it meets the bar. Here the manager's standards for a release note would become the rubric. According to Anthropic's May 12, 2026 recap, outcomes was available to all developers on the Claude Platform.